**Textbook passage: narrowing research in a deployed Claude Opus 5.6 agent**

An agent with search or document tools decides for itself how much material to read. On some tasks Claude Opus 5.6 reads more than Claude Opus 5.5 does, and at times more than the task calls for. For work other than coding, the remedy is a short instruction at the start of the system prompt:

```text
Keep each tool output small. Use narrow search terms and print only the few lines or the one section you need. Widen only if the first look misses. The reader sees only your final answer, not your research, so anything you found and left out is lost to them.
```

Anthropic's testing found that this text cut cost by 10–33 percent on document and research tasks. Scores on web research and workflow evaluations fell slightly, so quality needs checking on the application's own tasks. The text isn't recommended for coding.

Deployment requires care. A revised system prompt belongs in new conversations only, since editing it mid-conversation can fail the prefix check and make the Claude API return a 400 error. Conversations already running take added instructions in a new message. If the application delivers an instruction as a system message that follows tool results and Claude Opus 5.6 ignores it, opening that message with an introductory line is the recommended fix.

Effort, the main control for how much the model thinks, deserves a separate measurement. A level chosen on Claude Opus 5.5 doesn't yield the same amount of thinking on Claude Opus 5.6. Testing starts at `medium`, covers several levels including `low`, and compares quality, tokens, and cost per task.